**`allowedTools` and `settings` alongside settings files (TypeScript Agent SDK)**

The `allowedTools` and `settings` options of the TypeScript Agent SDK let an application pass configuration in code. Permission rules passed through either option add to the rules in the loaded local (`.claude/settings.local.json`), project (`.claude/settings.json`) and user (`~/.claude/settings.json`) files. Single values behave differently: for most of them, Claude Code takes the value in `settings` over the value in those files.